**Tracing the origin of a Claude Tag setting**

When a Slack channel's Claude Tag configuration isn't what you expected, two questions matter: which settings are in effect there, and where did each one come from? The Claude Tag API, a beta that only Claude Enterprise organizations can access, answers both. To get the settings together with their origins while debugging, use the API to read what applies in the channel.